Protected Zoom API routes come last in a four-step chain when tokens are managed automatically and expire through a time-to-live (TTL) setting. Working backward from those routes, the preceding layer is a Redis cache with TTL-based expiration, before that a middleware named `tokenCheck` that handles tokens, and at the top an Express app. This ordering is the architecture laid out by the S2S (Server-to-Server) OAuth with Redis example in the partner-built Zoom plugin, found in Anthropic's knowledge-work-plugins repository.